**Idle tunnels under srt's `tlsTerminate`**

`tlsTerminate`, the TLS termination option of Anthropic Sandbox Runtime (srt), closes idle tunnels and frees their slots. A tunnel past its handshake is idle when it has no request on it and nothing queued for its client. It is closed 10 s after its ClientHello if no whole request head has arrived, and 6 s after a response if no request has followed. The 6 s is 1 s later than the `Keep-Alive: timeout=5` that responses carry. A whole request is treated differently and may wait for its response without limit.